Helping teams build and deploy cloud-hosted agents at scale was the aim behind four capabilities that Anthropic presented in San Francisco at Code w/ Claude SF 2026. By the company's May 12, 2026 recap, all developers had access to them. The four were named dreaming, multiagent orchestration, outcomes, and webhooks, and they belong to Claude Managed Agents on the Claude Platform.